`/tmp/swa-agent/public` is the directory to mount into the spiffe-helper sidecar when a Kubernetes workload uses Idira Secure Workload Access (SWA) to federate to the Claude API. It contains `api.sock`, the SWA Agent socket from which spiffe-helper fetches the JWT-SVID identity token. Use a `hostPath` volume and keep the path the same inside the sidecar. Choose the directory over the socket file itself, because a directory mount continues to work after the SWA Agent restarts.